Six weeks of workshops, three sign-off rounds and a hand-typed requirements document: that is how Malik, a product manager for a ticket-booking app, learns what to build. He wants a shorter path from customer complaints to something both engineers and their AI tools can act on.

His current routine is the traditional Plan stage of the software development lifecycle (SDLC), where requirements are gathered by committee, distilled through workshops and sign-offs, and written up by hand. Claude Academy's AI-native SDLC playbook describes the alternative. Claude synthesizes pain points straight from the sources and captures them in a file named `intent.md`, which is human readable and machine actionable. Malik can read the file, and an agent can work from it. The matching play in the playbook is "Capture as intent.md," which has no prerequisites.